**Q: I've run automated incident tooling for years, and the hard part is always reconstructing what it did afterward. Does Anthropic's SRE agent webinar address that?**

It does. The agent in "Cooking with Claude: Building an SRE Incident Response Agent" is built with Claude Managed Agents, and Anthropic describes the build as having full observability in the Console. Reading the full session trace in the Console is one of the things the webinar teaches. That observability covers the whole build as presented: the webhook that kicks off the agent, the Skill that teaches it runbook conventions, and the custom tools that open a pull request behind a human's final call.